Kenji, a data analyst, installed a Claude Code plugin from a marketplace that another team runs. It isn't working, and an error mentions a file that was "not read." He wonders whether he should start editing the plugin's files himself.

For a person who installed a plugin and doesn't maintain it, the step is to report the message to the plugin's author. This applies to `path not read`, where Claude Code skipped an MCP or LSP server file because of its path, and to `Plugin not loaded: its manifest ... was not read`, where nothing from the plugin loads. Rewriting a path or replacing a symlink is the maintainer's job.

One case is in Kenji's own hands: if the manifest message ends with `EACCES`, he restores his execute permission on every directory leading to the manifest.